**Migrating a Mythos Preview conversation: where does the reasoning survive?**

Only two targets let a conversation leave Claude Mythos Preview with its thinking blocks still in use: Claude Fable 5 and Claude Mythos 5. A move to Mythos 5.1, for instance, yields answers without the Preview reasoning. Those two models have a restricted reading list of their own. Besides Mythos Preview, they read one another, Claude Opus 5, and the earlier models (Opus 4.8, Sonnet 5, Haiku 4.5, and older Opus, Sonnet, and Haiku versions), and nothing else.